"Is that a typo?" asks a new hire on a kayak outfitter's river-flow app, pointing at a field name that appears twice in a row. The app has Claude run code through the Claude API, and the line is correct.

In the Anthropic Go SDK, `b.Content.Content` on a code execution result block lists the files that Claude generated, each with a `FileID`. Where it is read depends on the block. On a `BashCodeExecutionToolResultBlock`, read it inside the success branch. On a `CodeExecutionToolResultBlock`, read it after the switch on `b.Content.Type`, a position that also collects files from encrypted results.

```go
case anthropic.BashCodeExecutionToolResultBlock:
    if b.Content.Type == "bash_code_execution_result" {
        for _, output := range b.Content.Content {
            fileIDs = append(fileIDs, output.FileID)
        }
    }
case anthropic.CodeExecutionToolResultBlock:
    switch b.Content.Type {
    case "code_execution_result", "encrypted_code_execution_result":
        fmt.Println("exit:", b.Content.ReturnCode)
    default:
        fmt.Println("error:", b.Content.ErrorCode)
    }
    for _, output := range b.Content.Content {
        fileIDs = append(fileIDs, output.FileID)
    }
```